A cloud architect at a retailer is reorganizing the company's KMS accounts. One Claude Workspace already encrypts its data under a key registered months ago, and he assumes he can edit that registration to point at a key in the new account.

The registration is an external key config, the `BetaExternalKey` object created by the Claude API's beta endpoint `POST /v1/organizations/external_keys`. Configs are organization-scoped: they belong to the organization, and Workspaces attach to them. Once any workspace references a config, its provider fields (the KMS provider identity and auth coordinates in `provider_config`) become effectively immutable. The reason is that existing encrypted data needs the config for decryption.

His migration plan therefore has to treat the provider fields of the referenced config as fixed. For future keys, the time to check `provider_config` for mistakes is before the first workspace references the config.